If the Claude Console refuses your bucket, or you want a different one later, talk to your Anthropic account team before connecting or moving to another. Under the Enterprise Frontier Safeguards beta on Claude Platform on AWS, these choices are hard to take back. A bucket in use by a workspace becomes tied to your organization, with a storage destination you can't delete. One setting also can't be emptied once saved, for as long as the workspace stays on the feature: **Safety Case and Transcript storage**.